**When inference profile discovery is unavailable**

Profile discovery is Claude Code's listing of the inference profiles in your Amazon Bedrock account, which lets it see whether a profile with the preferred region prefix exists. When discovery is unavailable, Claude Code applies the preferred prefix, whether it came from your AWS region or from `ANTHROPIC_BEDROCK_REGION_PREFIX`, without checking availability. Requests then fail with a 400 error if the account doesn't have inference profiles with that prefix enabled.